**Every time a big client uses our app more, our Claude API bill climbs. Those same clients have their own Anthropic accounts. Anything built for this?**

Linked billing addresses that situation. It's a beta feature of Claude Platform OAuth on the Claude API that lets a customer pay for the Claude usage inside your product through their own Claude organization, so you don't have to carry that cost. Picture a logistics company that already pays Anthropic for its own Claude usage: it links its organization to your app one time, and you then choose per request whether it pays or you do. The fit is best when most of your users are Claude Platform customers with their own organization. As prerelease software, it can change during the beta and might not be suitable for production use.